An editor at a trade magazine, Rosalind, wants her agent to highlight a whole paragraph in the web editor before replacing it, and her developer asks whether anything beyond a single click is available. The browser toolset in Anthropic's beta Messages API includes three more click tools. `triple_click` performs a triple left-click, which typically selects a line or paragraph, so it is the one to try for her task. The word "typically" matters, because the selection is the usual outcome and not a guarantee. `double_click` performs a double left-click, and `middle_click` performs a middle-click. Each of the three acts either at a viewport coordinate or on an element by reference, where the reference comes from a prior `read_page` or `find` result.